**`gcloud storage ls` on our EFS bucket says "One or more URLs matched no objects." Did I get the path wrong?**

Check the path first. In a Cloud Storage bucket used for Enterprise Frontier Safeguards (EFS, in beta) customer-owned storage, Sealed Safety Data arrives under `<organization_id>/safeguards-data/slab/`. Build the URL from the `bucket_name` and `organization_id` you gave the apply command:

```bash
gcloud storage ls gs://acme-claude-retention/8a3f2c1e-5b7d-4e9a-a1c6-2f4e8d0b7c35/safeguards-data/slab/
```

Here `acme-claude-retention` is the bucket name and the long ID is the organization ID. Send test requests with no sensitive data to the workspace before you list. If the path is right, the test requests went out, and the command still stops with that message, contact your Anthropic account team. An **Active** status doesn't settle it, because it can show before objects arrive.